**Q: My understanding is that Claude Duet checks in once in the morning and then mostly leaves you alone. Have I got that right?**

Yes, that is the rhythm Anthropic describes for Claude Duet, its proactive agent in research preview. Every morning it briefs you and drafts next steps, and after that it goes quiet until something needs you. You can also start work yourself during the day. Send it a message and it can set up a meeting or build a dashboard, and it shares the result with you once it is done. Beyond the morning brief, expect to hear from it when a task is finished or something requires your attention.